An empty list stands in for the violated categories whenever Anthropic's binary moderation example finds no violation, or finds one without a `categories` key in Claude's parsed JSON reply (`assessment`). That conditional, defaulting lookup belongs to the Python function `moderate_message`. No condition and no default appear in the risk-grading example for the Claude API, `assess_risk_level`, which uses plain square-bracket indexing.

```python
# Conditional, with a default: moderate_message
violated_categories = assessment.get("categories", []) if contains_violation else []

# Direct index: assess_risk_level
violated_categories = assessment["categories"]
```